To reach app.gc.ai from Claude, the GC AI plugin relies on an included connector, listed in the Claude marketplace under the name Gc AI. Alongside that connection, the plugin covers four jobs in a user's legal knowledge base. Posing a grounded legal question is handled by ask, grouping files into a matter by organize-matter, reviewing documents against a playbook by review-document, and carrying out a whole task end to end by gc-ai-analyst.